**The Shopify and Stripe double-count risk in report-builder**

The report-builder skill in Anthropic's small-business plugin flags a double-count risk between sales and payment systems: a Shopify order settled through Stripe appears in both. Its rule for Claude has three parts. Pick one system as the revenue source for each report, state that choice in the report's summary, and use the other system only for fees and timing.